**Q: Long story short: my agent fell behind on reading output, the server paused several scripts, and now the session is at its budget cap. I really don't want to lose those scripts. What do I do, and how fast?**

Raise or remove the session budget now. In Claude Managed Agents (beta) with async tools, scripts that the server paused because the agent has a lot of unread output are at risk at the cap: the server ends them once none of that thread's calls is running or waiting on you. To keep them, the budget change has to happen before any open call on that thread gets a result. If a call is waiting for your answer, hold the answer back until the budget is raised or removed, and reply afterward.